**Is giving each workload its own vault enough isolation in Claude Managed Agents, or do I need more?**

Separate vaults inside one workspace don't isolate workloads from each other. In Managed Agents (beta), whoever can start sessions in a workspace can reference that workspace's vaults, so a less trusted workload could name the vault meant for a more trusted one in `vault_ids`. The boundary to use is the workspace. Put vaults for workloads with different trust levels in different workspaces, and confine each workload to a single one. Do that with a Workload Identity Federation rule enabled only in that workspace where you can, or else with an API key scoped to it.